Confirming that a dependency script leaves out generated files is part of one reviewer's job, along with examining platform-specific variants. A second reviewer concentrates on the biggest files and those heaviest in macros. These adversarial picks make up half of each 20-file sample, and the rest are random files taken from separate halves of the file list. This sampling scheme belongs to the skeptic review in the Claude Code Migration Kit's `prompts/01-dependency-map.md`.